Combining server-side fallback with a Claude API message thread (the beta feature that lets you send only new messages each turn) is a choice made for the whole thread. Don't include it on the create request and then drop it on later turns, and don't add it midway. If you want it, put the `fallbacks` field on all requests of the thread, and otherwise leave it off all of them.